# Troubleshooting: sign-in changed for one domain and nobody knows why

**Symptom.** Users from one of the organization's domains report a different sign-in experience. The Claude Compliance API feed at `GET /v1/compliance/activities` can show which identity-related settings changed.

**Check the single sign-on (SSO) requirement.** `org_domain_sso_enforcement_updated` means that a verified domain's SSO requirement changed. The change is tracked per surface.

**Check SSO routing, and compare both lists.** `org_domain_sso_routing_updated` is recorded when a verified domain's routing was saved or changed. It lists the identity provider connections that the domain's users sign in through, before and after. A save that changed nothing also produces this activity, with two identical lists, so its presence alone does not prove that routing moved.

**Check the domain's own status.** `org_domain_add_initiated` shows only that verification was initiated. `org_domain_verified` shows that the domain was verified, and `org_domain_removed` shows that it was removed.

**Check the directory.** Directory sync setup begins with `org_directory_sync_add_initiated`, activation is `org_directory_sync_activated`, and deletion is `org_directory_sync_deleted`. A resync starts asynchronously with `org_directory_resync_started`, and its outcome is a separate activity: `org_directory_resync_completed` on success or `org_directory_resync_failed`.

**Check Microsoft Entra.** `org_entra_tenant_linked` and `org_entra_tenant_unlinked` record a Microsoft Entra tenant being linked to the organization or unlinked from it.

**Check discoverability.** Admin changes to organization discoverability are recorded separately from the domain events, as `org_discoverability_enabled`, `org_discoverability_disabled` and `org_discoverability_settings_updated`.